The figures 0.50, 0.01 and 25 that appear as thresholds in a Xero month-end close are not tied to one fixed currency. Each is read in whatever base currency the organisation uses. The 0.01 figure, for instance, is the tolerance for treating two document totals as the same when scanning for suspected duplicates. This currency rule is set out in the Xero reconciliation reference of month-end-prep, a skill in Anthropic's Small Business plugin.